**Q: We route Claude Code through an LLM gateway with `ANTHROPIC_BASE_URL`, and every single request fails with a 500. I thought tool search was off behind gateways, so that can't be the cause, right?**

It can be. Tool search was off behind a gateway only before v2.1.304, when you had to turn it on with `ENABLE_TOOL_SEARCH`. From v2.1.304, Claude Code by default sends `defer_loading` tool fields and `tool_reference` blocks, along with the `anthropic-beta` header that enables them.

When `ANTHROPIC_BASE_URL` points at an LLM gateway and every request fails with a 5xx server error, check that both the gateway and its upstream accept these tool search fields.